# Worked example: submitting two plugins from one repository

A team keeps two Claude plugins in the GitHub repository `acme/tools` and wants both in Anthropic's directory. The manifests are at these paths:

```text
plugins/notes/.claude-plugin/plugin.json
plugins/tickets/.claude-plugin/plugin.json
```

Releases come from the branch `release/stable`, and the `tickets` plugin references a remote MCP (Model Context Protocol) server that the team built and hasn't submitted yet.

**Counting submissions.** The developer portal at claude.ai/directory/manage treats each plugin folder as its own submission, so the two folders mean two **Plugin bundle** submissions. The team's server adds a third, made with the **MCP connector** option, which gives one remote MCP server its own connector listing.

**Checking locally.** From `plugins`, the folder that contains both plugin folders, the team runs:

```bash
claude plugin validate ./notes
claude plugin validate ./tickets
```

The command catches formatting and structure problems. It doesn't replace the portal's **Validate** step, which runs more checks. The directory's checks cover `plugin.json`, the README, the license, and the rest of the plugin folder.

**Filling in Source.** **Repository** accepts a URL or `owner/repo`, and a pasted link to a folder on a branch normally fills in the path and branch. Because `release/stable` contains a slash, the team skips the folder link and types the values for `notes`:

| Field | Value |
|---|---|
| **Repository** | `acme/tools` |
| **Plugin path** | `plugins/notes` |
| **Branch or tag** | `release/stable` |

Entering `acme/tools@release/stable` in **Repository** is the other way to give that branch. **Plugin path** is filled in because the plugin isn't at the repository root. The second submission uses the same values with `plugins/tickets`.